While refereeing a short note, a retired professor stalls on a construction that uses an enormous, fast-growing function. She spends an hour looking for why it must be so large, then finds that a simple linear function would have done.

Anthropic's math-olympiad plugin targets this in the "Overkill" step of its Presentation Pass Prompt, the instructions in `presentation_prompts.md` that a fresh agent follows when rewriting a verified proof. The step asks whether any bound is stronger than needed and whether any construction is more general than the problem requires. Its rule is concrete: if a double exponential works but a linear function also works, use the linear one, because "the reader will wonder what the double exponential is hiding." The general instruction is to "Match the strength of each tool to the strength of what it's proving."